Which metric is this round after, and is higher or lower better? Which other metrics have to hold, what cannot be touched, and how large is the noise floor, the score movement due to chance? A subagent proposing a change to a Claude-powered app during eval hill-climbing is told all of this up front. It also receives the artifact as it stands, the `results.jsonl` rows for the train split including each complete `grade` dict, and the transcripts for those rows. Together these make up the analyzer prompt.